Claude stood out in StubHub's model testing, according to Anthropic's StubHub case study, because it could understand nuanced customer intent and retrieve relevant internal policies and context in real time. The case study does not specify which Claude version was tested. StubHub's Timothy Addison described the requirement: "We needed an AI model that could understand complex customer requests, pull the right information from our internal systems instantly, and deliver resolutions that match our human agents' quality."